**`Request timed out`**

`Request timed out` is the Claude Code error for a request that the API didn't answer before the connection deadline.

```text
Request timed out
```

The default request timeout is 10 minutes. The `API_TIMEOUT_MS` environment variable controls it in milliseconds, with a default of 600000. That value is the time each request attempt has to receive its response headers; it doesn't limit how long a streaming response runs afterward.